**Q: Claude Code worktrees in a monorepo: any way to avoid checking out the whole tree?**

Use the `worktree.sparsePaths` setting. When Claude creates a worktree, it checks out only the directories the task needs instead of everything in the repository. In a monorepo with `packages/api/`, `packages/web/` and `packages/shared/`, for example, a worktree for an API task doesn't need the frontend package.

Keep it separate in your mind from two other Claude Code settings for large codebases. `claudeMdExcludes` controls which CLAUDE.md instruction files load, and `Read` deny rules in `permissions.deny` block Claude from opening certain files. `worktree.sparsePaths` is the one that controls what gets checked out. All three are independent and can be used together.